**My `UserPromptSubmit` hook blocked a prompt in the TypeScript Agent SDK, but the result says `is_error: false`. Shouldn't that be an error, and where's the reason?**

It is reported as a success. When a `UserPromptSubmit` hook blocks a message that starts its own turn, or stops it with `continue: false`, your application receives a success result with `is_error: false` and `num_turns: 0`. Like other results, it echoes the message's `uuid` in `user_message_uuid`, so you can tell which message was affected.

Don't look in `terminal_reason`, the field that normally says why the loop ended, because this result doesn't have it. Read the block message or stop message from the `result` field instead. All of this applies to messages that start a turn; a message blocked while another turn is running is handled differently.